The amendment-history skill in Anthropic's claude-for-legal commercial-legal plugin, which traces how a contract changed across its base agreement and amendments, instructs Claude to build a working index of the documents before producing any output. The index is meant for internal use: Claude is to rely on it to drive the output, and the skill says not to show it to the user.